**Decision guide: what Claude offers once close-month has run**

The close-month skill in Anthropic's Small Business plugin closes a business's books, refreshes the cash forecast and publishes a close packet. It then tells Claude to confirm those three outcomes in one line and suggest where to go next. Claude leads with the single most relevant step and may add no more than two others, for a maximum of three offers. Anything that the owner declined earlier in the same session stays off the list.

**Did the forecast flag a payroll risk?** In that case the offer is "can I make payroll", which runs `/plan-payroll`. The skill ties this suggestion to a flagged payroll risk.

**Is collecting money the next concern?** "Who owes me money?" runs `invoice-chase` on the accounts receivable (AR) that the close just confirmed.

**Should these numbers recur?** "The weekly pack, on schedule" runs `/report-pack`.

**Does the owner want the flow to use a tool that isn't connected or listed?** The skill names ledgers (MYOB, NetSuite, QuickBooks, Xero, Zoho Books) and optional connectors (Gusto, PayPal, Ramp, Shopify, Square, Stripe), and calls its connectors "the tested paths, not a wall." For another tool, Claude is told to offer `build-connector`. That skill looks in the connector directory first and connects through Zapier otherwise; it never hand-builds against a raw API. After the connection exists, close-month treats the new tool like any other optional connector and applies the same approval gates to it.